Oskar is defining a database table to log what comes back each time his publishing team blanks out an entry in an agent's memory history. He needs the list of columns before he writes the migration.

His calls go to Redact a Memory Version, a beta endpoint of the Claude API on Amazon Bedrock. Its example 200 response is a memory version object, meaning one entry in a memory's history, with `type` equal to `"memory_version"`. The other fields shown are `id`, `content`, `content_sha256`, `content_size_bytes`, `created_at`, `created_by`, `memory_id`, `memory_store_id`, `operation`, `path`, `redacted_at`, and `redacted_by`. In that sample, `operation` is `"created"`, `path` is `"/preferences/formatting.md"`, and `created_by` is a nested object.

Oskar makes `content`, `path`, `content_size_bytes`, and `content_sha256` nullable, since a redacted version has them set to `null` when retrieved. The sample also shows `null` for `redacted_at` and `redacted_by`.